The monthly API bill for a veterinary clinic's follow-up agent has doubled, yet its answers read the same as before. The developer fears that sending less to Claude will make the replies worse.

On Claude Platform, most agent requests carry tokens that never influence the answer, and removing them rarely costs output quality. There are two places to look.

Input trimming shrinks what enters a request: dynamic filtering in the web fetch tool, image resizing, tool search with deferred loading of tool definitions, and programmatic tool calling.

The context lifecycle limits what a long session keeps: context editing clears stale tool results, and automatic compaction stops a loop from carrying its whole history forward.

Not every one of these levers saved money when Anthropic measured it, so the developer should judge each change by its net effect on the clinic's own runs.